`agent` accepts either a string or an object when a session is created with `POST /v1/sessions` in Claude Managed Agents (beta):

```
agent: "agent_abc123"
agent: {type: "agent", id, version}
```

The first line is the string shorthand. It carries only the agent's ID and resolves to the latest version of that saved configuration. The second line is the object form, which states the version explicitly so the session runs on the one named.